**What a notice on AI-written legal summaries should say**

*Designer asked me for footer text on the screen where we show contract summaries from Claude. I was going to put "Powered by AI" and move on. Enough?*

That covers only half of it. A disclaimer or legal notice for Claude-generated legal summaries should clarify two things: that the summaries are generated by AI, and that they should be reviewed by legal professionals. Your draft states the first and omits the second.

The reason is exposure. Mistakes in a summary could lead to legal liability for your organization or for its clients. Alongside writing the notice, your team should work out the legal implications of such errors before the feature goes to production.